**Can I validate our new EFS workspace by replaying some real customer prompts?**

Not yet. The final setup step for Enterprise Frontier Safeguards (EFS), in beta on Claude Platform, uses test requests that contain no sensitive data. Until your bucket selection takes effect, Sealed Safety Data (encrypted prompts, responses, and model reasoning) might go to Anthropic-managed storage.

1. Send the workspace harmless test requests.
2. Open the bucket selected under **Sealed Safety Data storage** and watch for new objects under `slab/` or `safeguards-data/slab/`.
3. After the first new object arrives, wait 10 minutes before sending real traffic.

The check fails as evidence when another workspace already sends data to the same bucket, since new objects then don't show that your change took effect. In that case, ask your Anthropic account team before real traffic starts.